**Q: Steps in `/analyze-bond-rv`, in order?**

The `/analyze-bond-rv` command of the LSEG Financial Analytics Plugin (anthropics/financial-services repository) lays out six steps for judging a bond's relative value:

1. Gather the bond identifiers from the user.
2. Price the bond or bonds with `bond_price`.
3. Get the risk-free yield curve with `interest_rate_curve`.
4. Get the credit spread curve with `credit_curve`.
5. Run scenario analysis with `yieldbook_scenario`.
6. Synthesize the report.

The four middle steps each call one LSEG tool. The first step collects the inputs, and the last one assembles the results into tables and a rich/cheap assessment of the bond.